# Worked example: replacing a login from the terminal with the MCP Inspector

A developer signed in to the remote MCP server `https://api.example/mcp` through the MCP Inspector and now suspects that the stored OAuth token carries the wrong scopes.

First, she checks what is saved. The CLI flag `--list-stored-auth` shows the OAuth state on disk, printing `{ oauthStatePath, storedServerUrls }` and exiting without a connection:

```bash
mcp-inspector --cli --list-stored-auth
```

The server's URL appears in the list, so she reads the token's claims, the fields encoded inside it:

```bash
mcpdo auth/show https://api.example/mcp
```

The output contains the decoded access-token claims. The token itself is never printed by `mcpdo auth/show`. She could also have opened the **Auth** tab in the Inspector's terminal interface (TUI), which decodes issuer, audience, subject and scopes, and gives issued-at and expiry relative to the present. The TUI's claims are unverified.

A scope is indeed missing, so she starts a fresh login:

```bash
mcp-inspector --cli --transport http --server-url https://api.example/mcp \
  --relogin --method tools/list
```

`--relogin` deletes the stored OAuth for that server URL, revokes the grant at the authorization server and begins again. Adding `--no-revoke` skips the revocation, and the flag applies to HTTP/SSE only. The new login is interactive, so it needs a TTY on stdin or stderr, or `MCP_AUTO_OPEN_ENABLED=true`; without either, the CLI fails with `auth_required`.

Had she wanted only to remove stored OAuth state, `mcpdo auth/clear` is the `mcpdo` command that clears it.